**Does the chat exporter's key reach agent work too?**

For a year, a veterinary-clinic chain has pulled its staff's claude.ai chats into a reporting database. Now the developers use Claude Code and the office managers use Cowork, and the analyst wants those runs in the same database. She assumes she must request another permission.

Her existing permission is enough. In the Compliance API, the scope `read:compliance_user_data` on a Compliance Access Key (prefix `sk-ant-api01-`) covers session data as well as chats, files, and projects. With it, the key lists the sessions that the organization's users run in Claude apps and agents, such as Cowork and Claude Code, and retrieves their transcripts.

She can confirm the scope in the **Scopes** column of the **Keys** section on the API settings page in claude.ai. For Claude Enterprise organizations, local session transcript content is captured only while the Compliance API is on.